**Briefing: "Build AI agents using Claude in Microsoft Foundry" at Code with Claude**

"Build AI agents using Claude in Microsoft Foundry" was a Code with Claude session in San Francisco. It ran as a hands-on workshop, so the participants did the setup and the building themselves. Its listing is on claude.com at `https://claude.com/code-with-claude/session/sf-build-ai-agents-using-claude-in-microsoft-foundry`.

The listing named three tasks for attendees, in this order:

1. **Provision Claude in Microsoft Foundry.** Microsoft Foundry was the place where participants set Claude up for use.
2. **Connect it to a real MCP server with Claude Code.** MCP stands for Model Context Protocol. Claude Code was the tool for making this connection.
3. **Build a working agent.** The agent was the end product of the workshop and the subject of its title.

Anthropic's description also said what people would take away: "You'll leave with running code and a cupcake to prove it." The promised technical result was therefore code that ran by the time the workshop ended.